**One role to read everything?**

Someone who must read encryption key registrations, Safety Cases data, usage reports and cost reports cannot do so with the read-only predefined role on Claude Models on Google Cloud (Anthropic managed). Key reads check `externalKeys.get` or `externalKeys.list`. Reports check `usageAnalytics.list` or `costAnalytics.list`. Safety Cases API reads check `complianceReviewCases.get`, `complianceReviewCases.list`, `complianceReviewNotices.list` or `complianceReviewItems.get`. Although all eight end in `get` or `list`, they come only with `roles/claude.admin` among the predefined roles. The `get` and `list` coverage of `roles/claude.viewer` is limited to workspace resources.